**The code exchange timed out**

A timeout during the Linked billing code exchange (beta) leaves the back end of a Claude Platform OAuth app unsure whether `auth.claude.com` received the single-use authorization code. Send the same code once more, since neither outcome does harm. A request that was lost on the way is completed by the retry, provided that it falls within the code's 5-minute life. A request that did arrive has already used the code, so the retry alters nothing and answers with `invalid_grant`.